While preparing flyers for a new branch, an office administrator searches Telnyx for local phone numbers and finds one that is easy to remember. Before it goes to the printer, he wonders whether seeing it in the search results means the company already holds it.

The Telnyx AI plugin in the Claude marketplace has a skill aimed at this doubt, called `telnyx-numbers`. It is an offline Telnyx diagnostic on two linked topics, number availability and account ownership. The question it addresses is worded in the plugin's listing as: "Does a phone number in an availability search belong to my account?"

That is the administrator's question almost word for word. He can add Telnyx AI through the "Add to Claude" link on its listing and consult `telnyx-numbers` about how the number in his availability search relates to what his account owns.